An evaluation script on Grace's team loops over `claude -p` inside Claude Code cloud sessions. She fears a runaway loop and wants a ceiling lower than whatever applies today.

Her self-hosted runner, the process that executes sessions in a self-hosted environment (public beta, Team and Enterprise plans), permits these calls through `--nested-model-access`, which requires Claude Code v2.1.327 or later. `--nested-model-call-budget <n>` sets the maximum model calls per session through that access. The default is `200`.

```bash
claude self-hosted-runner \
  --environment-secret-file /etc/runner/secret \
  --nested-model-access true \
  --nested-model-allow "<model-id>" \
  --nested-model-call-budget 50
```

The variable form is `SELF_HOSTED_RUNNER_NESTED_MODEL_CALL_BUDGET`. Grace shouldn't treat it as a spending limit, since it counts calls and doesn't cap spend. The count also restarts with the runner, and when the session moves to another runner.